**Case study: one project manager's widening use of Claude**

*Subject.* Kostiantyn Vlasenko of Ukraine created the stress management app Respiro and was a winner of the Claude Opus 4.6 Hackathon. His story appeared on claude.com on May 1, 2026, as an entry in Anthropic's "Day zero: founder stories" series, which profiles startup builders.

*Starting point.* Before Respiro, Vlasenko's use of Claude centered on automating work tasks. Examples included Jira updates and posting meeting notes in Slack. The Claude Code CLI, the command-line interface, was a recent addition to his tools.

*The skill that transferred.* Vlasenko quickly concluded that his background in project management mattered more than coding skills. He said that managing agents inside his IDE (integrated development environment) was the same thing as managing real people, and that he was "really surprised how easy it was."

*Advice beyond code.* Claude also contributed a growth strategy that Vlasenko said would never have occurred to him. The suggestion was to contact psychologists and mindfulness practitioners who could recommend Respiro to their clients. After he acted on it, practitioners began recommending the app.

*Effect on his employer.* At Mythical Games, where he worked as a project manager, Vlasenko began committing code releases and shipping features directly. He passed his Claude folder and workflows to the engineering team. As a result, by May 1, 2026, Mythical had a small internal team delivering work entirely through Claude.

*Friction.* Vlasenko reported that the change was not smooth for everyone. "It's hard for some engineers to switch the mindset of not completely controlling every line of code," he said.